Unity's official plugin for Claude Code loads its skills automatically. The condition for loading is that the user is working on a Unity project in Claude Code. This applies to the curated skills that the plugin ships for game development, monetization, and performance optimization, which cover topics such as in-app purchases, localization, multiplayer, and Shader Graph.